An application can leave its system prompt and messages untouched and still fail the prefix check on Claude Sonnet 5.6. That check covers whatever precedes a replayed thinking block, tools included. If the tools come from an MCP server and the server's list shifts during a conversation, the Messages API sees changed content and by default answers with a 400 error. For any MCP server whose tool list can change, the migration step is to pin the list.